**Q: Exact header and setting to make Claude Fable 5.2 discard mismatched thinking blocks instead of failing? Downsides?**

Send the `thinking-binding-controls-2026-08-01` beta header and set `thinking.block_binding.prefix_mismatch_behavior` to `"drop_block"`. The relevant fragment of the request body:

```json
"thinking": {
  "block_binding": {
    "prefix_mismatch_behavior": "drop_block"
  }
}
```

Normally, Claude Fable 5.2 and Claude Mythos 5.2 requests get a 400 error when they fail the prefix check, meaning `system`, `tools` or an earlier message changed ahead of a thinking block. With this beta setting, the API drops the affected thinking blocks and the request continues. The response lists each dropped block in a top-level `input_transformations` array.

The downside is that dropping blocks can raise output tokens. Treat the setting as a stopgap while you fix the code that makes the edit.